**Q: I've been avoiding `/fork` on long Claude Code conversations because I figured the forked session loses the prompt cache. True?**

That concern was addressed in Claude Code 2.1.257, released September 1, 2026. The release improved `/fork` so that the new background session it creates keeps the prompt cache of the original conversation.

The fix lies in how the fork gets its worktree briefing. The briefing had been delivered as a change to the system prompt, and a changed system prompt is one of the likely causes of prompt-cache misses. From 2.1.257 the briefing arrives as a message instead, which lets the cache carry over.